**Inferring the project kind from which fields are present**

*Experienced integrator here. My plan is to check which keys exist on each project object from the Compliance API and decide from that whether it's classic or the newer kind. Sound?*

That check has nothing to work with. For a Claude Enterprise organization, the project endpoints put classic projects and projects in the new projects experience into one list, and both kinds carry the same fields. The value you want is `is_coordinated`: `true` marks the new projects experience (one ongoing conversation where Claude starts a thread per task), and `false` marks a classic project (a bundle of chats). In Python, with `project` as one parsed project object:

```python
if project["is_coordinated"]:
    kind = "new projects experience"
else:
    kind = "classic"
```